**Q: Our cluster signs tokens with an `iss` that's an internal hostname on port 8443. I was told Anthropic demands public URLs on 443, so I assume Workload Identity Federation is out for us?**

It can still work. The URL constraints in Workload Identity Federation cover only URLs that Anthropic actually connects to, and `issuer_url` isn't always one of them.

Whether it gets fetched depends on the issuer's JSON Web Key Set (JWKS) mode. Anthropic never fetches `issuer_url` in `explicit_url` mode, in `inline` mode, or in `discovery` mode with `jwks.discovery_base` set. In those three setups, the URL is only compared as a string with the `iss` claim of the JWT. An internal hostname or a non-standard port like 8443 is allowed there. Any URL that Anthropic does contact still has to meet the constraints.